A user who says "lock this session so it can't change" and a user who says "get rid of this session" want different things from Claude Managed Agents, and neither result can be undone. Locking leaves a read-only session that can never be unarchived, and it is done with `client.beta.sessions.archive(sessionId)`. Getting rid of it erases the session for good through `client.beta.sessions.delete(sessionId)`. Both methods sit under the SDK's beta namespace. Without an explicit request of either kind, leave the session where it is.